**Empty headers and no sessions after running `claude agents`**

Section headers with nothing but a description under them, and a single explanatory line above the input, are what Claude Code shows when no background session has been dispatched yet. The fix is to start one: describe a task in the bottom input, for example `investigate the flaky checkout test`, and press `Enter`. This screen is the initial state of agent view, the research-preview feature for managing background sessions.